**We disabled `browserExternalPageTools` expecting a full block, yet employees can still load outside sites in the Claude desktop app's Browser pane. Which key did we need?**

You needed `disableBrowserExternalNavigation`. The key you set restricts only Claude: it keeps Claude's tools from reading or acting on external pages, and people remain free to open those sites. To shut off external browsing in the Browser pane for people and Claude alike, use this managed setting instead:

```json managed-settings.json
{
  "disableBrowserExternalNavigation": true
}
```

Only the JSON Boolean `true` takes effect. Localhost dev server previews in the Code tab keep working, while the built-in browser in Cowork and chat is off for everyone. The desktop app reads both keys, and the Claude Code terminal CLI ignores them.